The mobile backend of a street-parking app calls Claude with a Developer API key that an engineer created outside Terraform, inside a workspace that Terraform manages. The team wants to tear that workspace down and assumes the key will survive, since Terraform never created it.

It won't. In the Anthropic Terraform provider, `terraform destroy` on an `anthropic_workspace` archives the workspace and its Developer API keys, and the archiving is permanent. The same pattern holds for `anthropic_service_account`: destroy permanently archives the service account together with its service account keys.

Before the teardown, the team should move the backend, and any job that uses a service account key, to credentials that are staying. Some resources have deletion protection, which is on by default. While it is on, `terraform destroy` stops with an error instead of archiving anything on that resource.